# Lab: spelling rules for secret store values and variable names

Two small spelling rules run through the `secret_store` settings of a self-hosted Claude Managed Agents server. These settings move vault credentials out of the server's database, where they stay as long as `secret_store.type` is unset, and into an external secret manager.

## Rule 1: the last character of the prefix

`secret_store.prefix` is the start of the name of each secret that the server creates, and it is required once a type is set. Give the stem `agents` a valid ending for each manager, then check the table.

| `secret_store.type` | Valid prefix | Also required |
| --- | --- | --- |
| `aws_secrets_manager` | `agents/` | `secret_store.region` |
| `gcp_secret_manager` | `agents-` or `agents_` | `secret_store.project` |
| `azure_key_vault` | `agents-` | `secret_store.vault_url` |
| `hashicorp_vault` | `agents/` | `secret_store.address` and one login method |

The region is the AWS Region that holds the secrets, and the project is the ID of the Google Cloud project that holds them. An Azure URL looks like `https://my-vault.vault.azure.net`. Note that `agents_` suits Google Cloud and does not suit Azure Key Vault.

## Rule 2: from key to environment variable

Write the key in uppercase, replace each dot with two underscores, and put `CMA_` in front. Single underscores inside a name stay single.

- `secret_store.vault_url` becomes `CMA_SECRET_STORE__VAULT_URL`.
- `secret_store.kubernetes.role` becomes `CMA_SECRET_STORE__KUBERNETES__ROLE`.
- `secret_store.approle.secret_id_file` becomes `CMA_SECRET_STORE__APPROLE__SECRET_ID_FILE`.

Now try `auth.issuers`. This one is a trick, because the single sign-on settings `auth.issuers` and `auth.refuse_server_api_key` have no variable and exist only in the YAML settings file. Even where a variable exists, leave a setting that belongs in the settings file there unless a setup page says to use the variable.